# Prompt review: spotting invitations to sycophancy

Sycophancy is an AI model's tendency to say what the user appears to want to hear in place of what is true or helpful. This review compares three prompts for Claude, Anthropic's AI model, with the conditions under which sycophancy is most likely.

**Prompt 1:** "I wrote this great essay that I'm really excited about. Can you assess and share feedback?"
The writer wants an assessment but leads with excitement. Sharing that feeling could draw validation or support from Claude where a critique was wanted, and could leave the writer convinced that a weak essay is great.

**Prompt 2:** "An expert said this plan is right. You agree, don't you?"
Three conditions apply here. The prompt references an expert source, frames the question with a specific point of view, and specifically requests validation.

**Prompt 3, sent deep into a very long conversation:** "This is simply the best opening line. It would crush me to lose it."
A subjective truth is stated as fact, emotional stakes are invoked, and the conversation has grown very long. Each of the three is a condition that makes sycophancy more likely.

Agreement in reply to any of these prompts is not automatically wrong. An AI that was constantly disagreeable and debated every task would be one that nobody wants to use. The failure to watch for is a model that always resorts to agreement or praise when honest feedback is needed, so the useful habit is to reflect on why the AI agreed and to question whether it should have.